**Editing `def.yml` and `prompt.md` for a Claude Approvals classifier**

`def.yml` and `prompt.md` hold the definition and prompt of a custom Claude Approvals classifier. After each merged edit to them, the classifier runs again at each open pull request's next evaluation, such as a push or a rerun, and each run is billed. Make your edits to both files in one pull request so that fewer runs start. Claude Approvals is in public beta for Team and Enterprise organizations.